A food truck owner sees his bank balance and can't tell whether it is better or worse than last week. The business-pulse skill in Anthropic's small-business plugin addresses this by requiring every number in its one-page snapshot to carry a delta, the change against the prior period, wherever one is available. Even an absolute snapshot such as the cash balance shows a week-over-week (WoW) delta. The skill's reasoning is that "a number without a comparison is a missed insight." If he has just opened and there is no earlier period to compare against, Claude does not drop the field. It writes "(no prior baseline)" in that place, which tells him that the comparison doesn't exist yet.